Hannah runs a batch job that drafts product descriptions. She wants a log line whenever the model declines a request, recording whether another model then took over.

The TypeScript Agent SDK reports this with two messages. Both have `type: "system"`, so she distinguishes them by `subtype`:

- `SDKModelRefusalFallbackMessage`, `subtype: "model_refusal_fallback"`, is emitted when the model ends the stream with a refusal and the turn is retried on a fallback model. It carries `original_model` and `fallback_model` and requires Agent SDK v0.3.170 or later.
- `SDKModelRefusalNoFallbackMessage`, `subtype: "model_refusal_no_fallback"`, is emitted when the model ends the stream with a refusal and no retry runs, for example because no fallback model is configured. It carries `original_model` and requires v0.3.193 or later.

```typescript
if (message.type === "system") {
  if (message.subtype === "model_refusal_fallback")
    console.log(message.original_model, message.fallback_model);
  if (message.subtype === "model_refusal_no_fallback")
    console.log(message.original_model);
}
```